**One YAML list or plain lines from `ant`**

To feed a Claude API list's items or a stream's events into a YAML parser, the `ant` CLI can gather them into a single YAML list, which is what `--format yaml` produces. Sometimes bare strings, one per line, are more useful. Select a string field with a GJSON path in `--transform`, then combine `--format yaml` with `--raw-output`:

```bash
ant models list --transform id --format yaml --raw-output
```

The selected IDs come out as plain lines, not as YAML list entries.